**Choosing columns for a tunnel report**

Lars, a systems analyst at a shipping company, is extending an existing report of his organization's MCP tunnels. He wants a name, an address, an owner and dates for each row, and needs to know what the data offers.

The report calls the Admin API endpoint `GET /v1/organizations/tunnels`. A sample tunnel object from its `data` array has seven fields:

```json
{
  "id": "tnl_01Hx9Kp2RtQvMn3sWbYdLcF8",
  "archived_at": "2024-11-01T23:59:27.427722Z",
  "created_at": "2024-10-30T23:58:27.427722Z",
  "display_name": "Production",
  "domain": "a1b2c3d4.tunnel.anthropic.com",
  "type": "tunnel",
  "workspace_id": "wrkspc_01AbCdEfGhJkLmNpQrStUvWx"
}
```

Lars maps `display_name` to his name column, `domain` to the address, `workspace_id` to the Workspace, and `created_at` and `archived_at` to the dates, with `id` as the row key. He also records that the endpoint is deprecated, is superseded by `/v1/tunnels` on the Claude API, and will be removed after a migration window.